A car-wash chain's scheduling chat throws a 400 in one spot only. The agent has asked the app to look up free bays, and before the lookup returns, the customer types "actually, make it Saturday."

Usually a Claude Managed Agents session (one run of an agent) queues messages and handles them in order. This moment is an exception. The session is waiting on the client, shown by `stop_reason: requires_action`, and in that state it accepts only settle events, which settle what is pending. Sending a `user.message` then returns a 400, unless the session has async tools.

Without async tools, the app holds the Saturday message and answers the pending call first. The bay lookup is a custom tool, so the answer is `user.custom_tool_result`. A call whose `evaluated_permission` is `ask` would take `user.tool_confirmation`. The held message follows once the session is no longer waiting.